**Q: p50, p90, p99: what do these mean for Claude request latency?**

They are percentiles, and they tell you which requests you are optimizing. The `/claude-api latency-optimize` workflow offers all three:

- **p50, "Typical":** the middle request. Half of the requests are faster and half are slower.
- **p90, "Slow":** the slowest 1 in 10.
- **p99, "Slowest":** the slowest 1 in 100.

The median, p50, is the default focus. Higher percentiles come into play when slow outliers or a deadline are the concern; for example, a machine caller with a deadline usually cares about the whole call at a high percentile. Keep in mind that p99 needs many tasks to measure reliably.